A renamed background session in Claude Code could lose its new name and fall back to the one it had at dispatch. This happened when the supervisor, which manages background session processes for the research-preview agent view, stopped the process and started it again. Claude Code v2.1.202 fixed the reversion, and names survived the restart whether they were set with `Ctrl+R` or with `/rename`.